**Building a long-running coding agent on the Claude API. Which dev commands typically go through the bash tool, and where does Git come in?**

Three patterns are common: running tests, building the project, and Git operations. With the bash tool, Claude names a command in a `tool_use` block and your application executes it in a persistent shell session. Typical commands look like this:

```bash
# Tests
pytest && coverage report

# Build
npm install && npm run build

# Git
git status && git add . && git commit -m "message"
```

Git has a second role in your case. In long-running agent workflows it can act as a checkpoint-and-recovery mechanism, giving the agent saved states to go back to.